**Q: Manual setup steps for the Linear × Claude Managed Agents quickstart?**

The by-hand route for the project in `managed-agents/linear` of anthropics/claude-quickstarts is four commands:

```bash
ant auth login                  # or export ANTHROPIC_API_KEY
ant apply agents environments
cp .env.example .env
bun run dev
```

The first line authenticates you with Anthropic, and exporting `ANTHROPIC_API_KEY` is the alternative. `ant apply agents environments` creates the agent and its environment and records their IDs in `claude-lock.json`. After copying `.env.example` to `.env`, follow the local dev checklist in `skill.md` for the Linear and webhook halves. `bun run dev` comes last, once that checklist is done.